All forty access events that a travel-itinerary app pulled from the Activity Feed passed their checks. Its developer now wonders whether forty is the whole story, or whether Anthropic's signed history holds a forty-first that never showed up.

Passing checks cannot settle that. In Claude Platform's Access Transparency transparency log (beta, read through the Compliance API), an inclusion proof shows that a specific event is present at its position under a signed checkpoint. It speaks for an event that was served, and does not by itself prove that the feed listed every leaf, or committed entry, in the log.

The log's entry bundles contain every leaf. Reading them gives the developer the complete set of committed events to compare with the feed. A very recent entry can briefly appear in the log before its event reaches the feed, which is not a discrepancy.